The siege skill in the math-proof plugin tells its orchestrating session not to read the workers' answer files itself. To see whether an answer file exists, the session uses this command:

```
test -s
```

Deciding whether the answer is finished is left to the bookkeeping script. The session also must not summarize mathematics in its own words anywhere a judge will read it; the skill's instruction is to "pass files, not paraphrases."